**Getting a local doc reference counted in the Zoom plugin's relationship graphs**

For a reference to a local doc to be counted in relationship graphs, it should be a real markdown link, not a filename wrapped in backticks. The link target is a path relative to the repository, such as `docs/example.md`, and never an absolute path from the contributor's machine. Each new `.md` file should in turn receive a link from at least one parent, index or `SKILL.md` file. These are the required markdown linking rules of the partner-built Zoom plugin in anthropics/knowledge-work-plugins.